# Letter to a new teammate: before you turn Claude's effort all the way up

Welcome aboard. You asked why our coding agent doesn't run at the highest effort level available, so here is the reasoning.

On the Claude Messages API, the effort parameter governs how much thinking, tool calling, and self-verification a model does. Each model has its own default. Lower levels usually cost less per task and often finish faster, and how much accuracy they give up varies with the model and the task.

Gains shrink near the top of the range. Anthropic measured Claude Opus 5.5 on a SWE-bench Pro subset, with costs counted per task rather than per solved task. At `low` it solved 87.4% for $0.11 USD, at its default `medium` 92.8% for $0.21 USD, and at `high` 95.3% for $0.29 USD. Moving to `xhigh` reached 96.7% in a single run, for $0.74 USD. That last step added 1.4 points for about two and a half times the cost.

Claude Sonnet 5.5 has a separate habit at `xhigh` and `max`: after finishing a task, it can start its own rounds of review, spending more time and tokens. If you run it there, copy the prompt under "Thoroughness at `xhigh` and `max` effort" in the Prompting Claude Sonnet 5.5 guide into the system prompt, which keeps that work on the task.

Our tickets differ from benchmark problems, so measure before proposing a change. Take a sample of real traffic and run two or three levels, each in its own session. Switching top-level effort partway through a session invalidates the prompt cache and distorts the cost comparison. The resulting curve also comes before any proposal for a second model, because a multimodel design has to beat it.